**Reviewing a PR. The author passes the agent ID outside the builder but the version inside it when updating a Claude Managed Agents agent. Looks inconsistent. Is it a bug?**

That split is the Java SDK's update pattern, so the PR is fine on this point. The agent ID is the first argument of `client.beta().agents().update(...)`. The agent's current version is set on the params builder along with the fields being changed:

```java
import com.anthropic.models.beta.agents.AgentUpdateParams;

var updatedAgent = client.beta().agents().update(
    agent.id(),
    AgentUpdateParams.builder()
        .version(agent.version())
        .system("You are a careful code reviewer.")
        .build());
```

Check that `.version(...)` receives the version the agent has now, as `agent.version()` does. The version that results from the change comes back on `updatedAgent.version()`.